`mcp_resource_to_file(resource)` converts a Model Context Protocol (MCP) resource to a file object for upload. It is one of the client-side MCP helpers in the Anthropic Python SDK, used when an application manages its own MCP client. Equivalent helpers exist in six more languages:

- TypeScript: `mcpResourceToFile(resource)`
- C#: `BetaMcp.ResourceToFile(resource)`
- Go: `mcp.ResourceToFile(resource)`
- Java: `BetaMcp.mcpResourceFiles(resource)`
- PHP: `BetaMcp::resourceToFile($resource)`
- Ruby: `Anthropic::Mcp.resource_to_files(resource)`